**Q: My analysts don't know SPL or KQL. I've heard they could still use Artemis just by asking in English. Is that accurate?**

Yes. Anthropic's case study on Artemis, a security platform built on Claude, says analysts can query their security data in English without knowing SPL, SQL, KQL or any other domain-specific language. An analyst can ask to see suspicious commercial VPN usage across the organization, then follow up to review a detailed report, and context is maintained across the interaction. Analysts can also hunt threats, build new detections through conversation and investigate specific alerts, with no specialized query skills required.